While checking a fix for one security finding, a reviewer may notice a different weakness that was already in the code and has nothing to do with that finding. The Claude Security plugin for Claude Code does not treat such a weakness as grounds for objecting to the patch; it assigns the matter to a scan instead. This rule is written in `patch-review-brief.md`, the brief that forms part of the patch reviewer's dispatch in the anthropics/claude-plugins-official repository.